**What goes into the bill for a Claude API request that uses tools?**

Three things make up the price of a tool use request (tool use is also called function calling). The first is the total number of input tokens sent to the model, and that total includes whatever you put in the `tools` parameter. The second is the number of output tokens that Claude generates. The third applies only to server-side tools, meaning tools that run on Anthropic's infrastructure rather than in your application: these can carry additional usage-based pricing. Web search is one example, with a charge for each search performed.